**Q: I assumed every LLM API has a "tool" role for results. Why doesn't MCP sampling have one?**

Not every API has it. SEP-1577 (Sampling With Tools, created 2025-09-30, a Final historical record of a Model Context Protocol design) contrasted two styles. OpenAI has the roles `"system" | "user" | "assistant" | "tool"`, nests `tool_calls` in assistant messages, and returns results like this:

```typescript
{
  role: "tool",
  content: '{"temperature": 20, "condition": "sunny"}',
  tool_call_id: "call_1",
}
```

The Claude API uses only `"user"` and `"assistant"`. It passes tool calls as `tool_use` content parts in assistant messages and results as `tool_result` content parts in user messages. The sampling types in the proposal have that same two-role layout, with `ToolUseContent` and `ToolResultContent` blocks. The current MCP specification remains the authority on requirements.